A developer at a property management firm collected two temporary credentials while replacing the certificate authority (CA) that setup created for a Claude Enterprise MCP tunnel, having asked for a second one partway through. She wonders when to get rid of them.

These are setup tokens, which an Owner creates under **Setup tokens** on the tunnel's page and which the setup run takes as input. She keeps her token until the tool-call test of the tunnel passes, the same point at which the old CA gets revoked.

Once the test passes, she has an Owner revoke each setup token obtained for this replacement, skipping any that is already revoked. In her case that covers both. Her install uses Helm, so she also deletes any `tunnel-setup` Secret, the Kubernetes Secret that held the token.